**What learners build in AI Fluency for Scientists**

AI Fluency for Scientists (beta), on Claude Academy, has learners build three things as they go:

- A workspace in which Claude already knows their research, so they can stop explaining it.
- An agent that finds the new papers in their field and reports to them every week.
- A benchmark of five tasks that shows whether a new model is better at their work.